Five tool names on one Claude marketplace listing contain the word Anchoring: `createSdkPresentationAnchoringAlign`, `createSdkPresentationAnchoringDistribute`, `createSdkPresentationAnchoringFeasibility`, `createSdkPresentationAnchoringSnap` and `createSdkPresentationAnchoringStatus`. Only the final word differs from one name to the next. These five make up the anchoring group among the 24 tools listed for a plugin that builds and edits presentation decks from the chat, the Zoho Show plugin for Claude.